A policy mod that the device's Claude Code managed settings install isn't copied to the host in a Claude Desktop SSH remote session. Claude Code on the host doesn't read the device's managed settings, so the plugin hooks that Claude Desktop copies run there without the policy mod. To have it apply in remote sessions, install it through each host's managed settings as well.